**The `jti` claim makes an assertion single-use**

`jti` is a JWT claim that limits how often Claude Platform's Workload Identity Federation accepts an assertion, the JWT a workload submits for exchange. An assertion carrying `jti` can be exchanged exactly once. Sending it again, whether from a retry loop or from a refresh that rereads a token that hasn't rotated, gets the second exchange denied. The Claude Console's authentication history lists such attempts as `jti_reused`. Minting a fresh assertion for every exchange fixes the problem.